Besides its `type`, `user.define_outcome` in Claude Managed Agents carries three fields. `description` states the task. `rubric` is a dict with `"type": "text"` and the criteria under `content`. `max_iterations` is optional, with a default of 3 and a maximum of 20. In this Python SDK event, `STARTER_RUBRIC` is a string variable that holds the criteria:

```python
{
    "type": "user.define_outcome",
    "description": "Write a competitor-pricing report as report.md",
    "rubric": {"type": "text", "content": STARTER_RUBRIC},
    "max_iterations": 5,
}
```